**Where it applies** is the part of a Claude Tag bundle's page that sets the places where the bundle, and any GitHub repositories in it, takes effect. Turning on the switch in the **Slack** row applies the bundle in every workspace and channel. Turning on the switch in a workspace's row applies it in that workspace. A single channel is added differently: click **Add place**, choose the channel under **Where**, and click **Add**. Finish by clicking **Save changes**.